**Telling a spending stop from a traffic spike in code**

A real estate platform generates listing blurbs through the Claude Messages API. Its error handler puts every HTTP 429 back on a retry queue. The team wants one reliable check that separates "too much traffic right now" from "the organization has reached its monthly spend cap", because the second case should notify a person.

On the Messages API, the error body identifies the spend-cap case. When a 429 comes from reaching the usage tier's monthly spend cap, the field `error.details.error_code` has the value `enforced_spend_limit_reached`.

```python
# body is the parsed JSON of a 429 response from the Messages API
code = body["error"].get("details", {}).get("error_code")
spend_cap_reached = code == "enforced_spend_limit_reached"
```

When `spend_cap_reached` is true, the handler skips the retry queue, since retries fail until access resumes. Such a response also lacks a `retry-after` header.